**Already holding an `sk-ant-admin...` key from the Claude Console. That gives me the full Compliance API too, doesn't it?**

Only some of it. The Compliance API is how you retrieve audit and activity data for your organization on Claude Platform, and a Console Admin API key reaches just part of that API. A Console Admin API key is the credential starting with `sk-ant-admin...` that a member with the admin role provisions for the Admin API.

If that key works for listing members or workspaces, don't take it as proof that every Compliance API endpoint is open to you. Decide which audit or activity data you need, then compare the key types under "Which key do you need?" on the Compliance API setup page before you build the integration.